**Question:** With everything renamed from Anthropic to Claude, do I need to change my API endpoints and environment variables?

**Answer:** No. When Anthropic unified its developer offerings under the Claude brand on September 16, 2025, API endpoints, headers, environment variables, and SDKs stayed the same. Existing integrations kept working without changes.

Names and website addresses are what moved:

- Anthropic Console became Claude Console, at platform.claude.com. Both addresses worked until January 12, 2026, and since then console.anthropic.com has redirected to platform.claude.com.
- Anthropic Docs became Claude Docs.
- The Anthropic Help Center became the Claude Help Center, moving from support.anthropic.com to support.claude.com.

You may want to refresh links in internal guides, but the rebrand requires no edits to your code.